# Listing federation issuers in the Claude API

The Claude API provides an endpoint called List Federation Issuers for organizations that work with workload identity federation (WIF). A `GET` request to `/v1/organizations/federation_issuers` returns the federation issuers in your organization.

Access to this endpoint is narrower than an administrator might expect. The caller must present an OAuth access token that carries the `org:admin` scope. Admin API keys are not accepted, so a script that holds only an Admin API key cannot list issuers.

The response is a JSON object with two top-level fields. The first, `data`, is an array of `FederationIssuer` objects, each describing an issuer. The second, `next_page`, is either a string or null. A string is an opaque cursor for fetching the following page, and null means there are no more results.

Four fields in the sample 200 response are a good starting point for recognizing an issuer record:

```json
{
  "id": "fdis_01SDCCSbTxrXDpWc1phhtcfK",
  "type": "federation_issuer",
  "name": "github-actions",
  "issuer_url": "https://token.actions.githubusercontent.com"
}
```

This excerpt omits the record's other fields. The `type` value is `"federation_issuer"`, and the `id` starts with the prefix `fdis_`. The sample issuer goes by the `name` `github-actions`, and its `issuer_url` is `https://token.actions.githubusercontent.com`.